A server that wants to receive Zoom meeting media over RTMS has to sign two handshakes, not just one. The first opens the control-plane connection, called the signaling WebSocket, and the second opens the data-plane connection, called the media WebSocket. Signing only the first is not enough: according to the connection architecture guide for RTMS in the partner-built Zoom plugin, kept in anthropics/knowledge-work-plugins, each of the two handshakes requires a signature produced with HMAC-SHA256.